**claude.ai says my tunnel already has two certificates**

*Our MCP tunnel in Claude Enterprise shows "Limit of 2 certificates reached", but one of those CAs expired. Shouldn't it have dropped off?*

No, expiry doesn't free the slot. A tunnel holds at most 2 certificate authorities (CAs, which sign the proxy's server certificate), and every CA that hasn't been revoked counts, expired or not. Revoking an unused CA is one of the setup repairs for these tunnels. Running setup again is another, and setup can fail while the tunnel is at the limit. The setup component adds, views and revokes CAs with a setup token, which an Owner creates in claude.ai for 1 or 7 days and revokes after setup. The steps are at https://platform.claude.com/docs/en/agents-and-tools/mcp-tunnels/claude-enterprise/repairs.